**Define tools: setup needs and platform list**

Defining tools for Claude presumes a Claude API key and a working SDK or cURL setup. The feature has stable status on all seven of these platforms:

- Claude API
- Claude Platform on AWS
- Amazon Bedrock
- Amazon Bedrock (bedrock-runtime)
- Microsoft Foundry
- Claude Models on Google Cloud (Anthropic managed)
- Claude Models on Google Cloud (Google managed)